**I'm in plan mode in Claude Code. What do I actually do now?**

New user here. I pressed Shift+Tab twice and it says I'm in plan mode, but I don't know what the routine is from this point.

**Answer:** The workflow has three stages.

1. Ask for a plan and say that nothing should be modified, for example: "Plan how you'd add rate limiting to the public API. Don't change anything yet."
2. Read what Claude proposes and adjust it by talking it through until it matches your intent.
3. Switch modes and tell Claude "do step 1."

Working this way is recommended for tasks that touch more than a couple of files, since misunderstandings surface during the review, ahead of any large diff.